# Code review: a shell script that retrieves a Bedrock session thread

The script below is meant to read one thread of a Managed Agents session (beta, Claude API) on Amazon Bedrock.

```bash
curl https://bedrock.$AWS_REGION.amazonaws.com/anthropic/v1/sessions/$THREAD_ID/threads/$SESSION_ID \
    --user "$AWS_ACCESS_KEY_ID:$AWS_SECRET_ACCESS_KEY"
```

**Host and method: fine.** Get Session Thread (Amazon Bedrock) is a `GET` request, and `https://bedrock.$AWS_REGION.amazonaws.com` is the regional Bedrock host that it goes to.

**Path parameters: swapped.** The route is `/anthropic/v1/sessions/{session_id}/threads/{thread_id}`. The segment after `sessions` takes `session_id`, which identifies the session that the thread belongs to. The segment after `threads` takes `thread_id`, which identifies the thread to retrieve. Both are strings, so the swap is easy to overlook. The values themselves offer a hint: in Anthropic's example response, the session ID begins with `sesn_`, the thread ID with `sthr_` and the agent ID with `agent_`.

**Authentication: incomplete.** The documented curl call authenticates with AWS Signature Version 4 and uses three pieces: `--aws-sigv4` with the region and `bedrock`, `--user` with the key pair, and an `x-amz-security-token` header with the session token. The script has only the second.

Suggested version, matching the documented call:

```bash
curl https://bedrock.$AWS_REGION.amazonaws.com/anthropic/v1/sessions/$SESSION_ID/threads/$THREAD_ID \
    -H 'anthropic-version: 2026-10-21' \
    -H 'anthropic-beta: managed-agents-2026-04-01' \
    --aws-sigv4 "aws:amz:$AWS_REGION:bedrock" \
    --user "$AWS_ACCESS_KEY_ID:$AWS_SECRET_ACCESS_KEY" \
    -H "x-amz-security-token: $AWS_SESSION_TOKEN"
```